Azure hosting on Microsoft Foundry rules out an entire Claude family that every other supporting platform offers for the beta browser and computer use toolsets, the Python and TypeScript SDK classes for web and desktop agents. Versions 5 and 5.1 of that family are on all the remaining platforms, Amazon Bedrock among them. Version 5.2 is absent from Bedrock too, which leaves it on the Claude API, Claude Platform on AWS, both Google Cloud offerings and Anthropic-hosted Foundry. This describes Claude Fable.